**The MCP Code of Conduct**

The Code of Conduct of the Model Context Protocol (MCP) project applies in every repository, channel and meeting. That scope takes in the specification repository and each SDK or tool repository in the `modelcontextprotocol` GitHub organization, the Discord channels where contributors discuss the protocol, and the open meetings of working groups and interest groups. It is one of the project's ground rules for contributors.